**Q: My request to create a dream in the Claude API was rejected with a 409 `conflict_error` because another dream is still holding the memory store. What should I do next?**

The right step depends on the other dream's status. In the beta Dreams API, this error appears when `output_behavior` is `update_existing` and another dream writing into the same memory store hasn't fully stopped. The error's `message` gives the other dream's ID when the server can identify it.

If that dream has already reached `completed`, `failed`, or `canceled`, retry after a short wait. Otherwise, wait for it to end or cancel it, and then retry. These requests check and cancel a dream:

```
GET /v1/dreams/{dream_id}
POST /v1/dreams/{dream_id}/cancel
```